When a Slack member who has connected a Claude account sends Claude a one-to-one direct message, the conversation runs under that member's own account and not under the organization's agent identity. Claude therefore can't use the organization's connected gateway, AWS role, Google Cloud identity, or authorization server there. A request made in a Slack channel is different, since Claude Tag uses the agent identity in channels, and channels are where its federated connections operate.